**How do I turn on my camera and mic and see myself on the page with the Zoom Video SDK for Web?**

Start the media first, then attach the video. The video-sdk skill of the partner-built Zoom plugin, in Anthropic's knowledge-work-plugins repository, calls `startVideo()` and `startAudio()` on `stream`, the object that `client.getMediaStream()` returns after joining. Rendering is a separate call: `stream.attachVideo()` takes a user ID and a quality such as `VideoQuality.Video_360P`, and it returns an element that you append to the DOM. Your own ID comes from `client.getCurrentUserInfo().userId`.

```javascript
await stream.startVideo();
await stream.startAudio();

const currentUser = client.getCurrentUserInfo();
const myVideoElement = await stream.attachVideo(
  currentUser.userId, 
  VideoQuality.Video_360P
);
document.getElementById('my-video').appendChild(myVideoElement);
```